`skills-dir` is the name Claude Code gives plugins auto-loaded from `.claude/skills/`. It also appears as a source value in two policy lists, `strictKnownMarketplaces` and `blockedMarketplaces`, in this form:

```json
{"source": "skills-dir"}
```

This value is valid only in policy lists. The name is reserved as well, so no plugin marketplace can be called `skills-dir`.